Correcting inaccurate personal information and limiting the use of sensitive personal information to specific purposes are two consumer rights added by the CPRA. They join three others: requesting disclosure of personal information collected, used and shared, requesting deletion, and opting out of sale or sharing. Discrimination against consumers for using these rights is barred. This list of California Consumer Privacy Act / California Privacy Rights Act (CCPA / CPRA) rights comes from `compliance-check`, a skill in Anthropic's legal plugin for in-house teams.